**Q: Deployed `allowedAdminConsoleOrgUUIDs` in managed settings. Half the fleet picks up our Enterprise Admin Console settings, half doesn't. Why?**

Check the Claude Code version on the machines that don't. The `allowedAdminConsoleOrgUUIDs` managed setting, which names your organization on computers that keep managed settings and still need an Anthropic API key, is only understood by Claude Code 2.1.336 and later. An older build skips the key entirely, so that computer pays no attention to your Enterprise Admin Console. Update those developers to 2.1.336 or newer. Also make sure `forceLoginOrgUUID` isn't still present in the same managed settings, because Claude Code ignores `allowedAdminConsoleOrgUUIDs` while that other setting exists.